**403 `permission_error`: your organization isn't billed directly**

One cause of a 403 `permission_error` with no error code in Claude Platform linked billing (beta) is how your own organization pays. If Anthropic doesn't bill your organization directly, it can't bill customers on your behalf, and the Claude API refuses the request. The fix is to bill customers from an organization that pays Anthropic directly.